**Q: Which Enterprise Frontier Safeguards guide covers failures for companies that serve Claude to their own customers? I only see setup instructions in my bookmarks.**

Add the Troubleshooting guide for platforms, at `https://platform.claude.com/docs/en/manage-claude/enterprise-frontier-safeguards/platforms-troubleshooting`. It's written for companies that serve Claude to customers, and it groups problems with Enterprise Frontier Safeguards (EFS) into three kinds: changes that get refused, controls that are missing, and error codes. Start by deciding which of those describes your symptom. An edit that doesn't go through falls under refused changes, while a setting you can't locate falls under missing controls. Keep in mind that EFS is in beta and is available under your agreement with Anthropic.